During outages, on-call engineers talk to a command-line troubleshooting assistant written in Go. They paste log after log, and each request to the Claude API grows because the tool re-uploads everything said so far.

The Messages API's message threads (beta) address this: the API holds the conversation briefly, and later requests carry only new messages. In the Go SDK, `github.com/anthropics/anthropic-sdk-go/v2` v2.2.0 or later, `NewThread` creates the helper and `Send` submits each turn, each with its own params type:

```go
thread := client.Beta.Messages.NewThread(anthropic.BetaMessageThreadCreateParams{...})
thread.Send(ctx, anthropic.BetaMessageThreadSendParams{...})
```

The first turn creates the thread and later turns continue it. A thread expires 5 minutes after its last request. If an engineer steps away longer and the API returns `thread_not_found`, the helper replays the full conversation once from memory. Pricing and rate limits are the same as without a thread.